**Valid and refused values for `hosts` in Claude Tag**

`hosts`, a list in the `match` object of a Claude Tag Bundle's domain entry, accepts three forms: an exact host like `example.com`, a subdomain wildcard like `*.example.com`, and `*`. The last is allowed only in an allow entry with no other host. An item can't include a scheme, a port or a path. The Claude Tag API, a beta for Claude Enterprise organizations only, also refuses a name with no dot, such as `localhost`, and a wildcard over a top-level domain, such as `*.com`.